Before adopting Claude Opus 4.8, an engineer might be asked by a colleague for the record of the model's safety evaluations, or for the decisions that were taken about its deployment. One document holds both kinds of material for this model version. It is called the system card, and anthropic.com hosts the Claude Opus 4.8 edition at https://www.anthropic.com/claude-opus-4-8-system-card.